Finding every spot that holds the old secret is the practical work of deploying a personal or service account key in place of a legacy workspace key on Claude Platform. The old key is replaced wherever the integration reads it. In Python SDK code like the following, the value comes from a secrets manager, so that entry is the one to update:

```python
client = Anthropic(api_key=key_from_your_secrets_manager)
```

If the code calls `Anthropic()` without a key, update the `ANTHROPIC_API_KEY` environment variable. Those two locations are the usual ones.